The dashboard panel was empty, yet the connectors answered normally. A site reliability engineer at a concert ticketing company had just set up a new MCP tunnel for Claude Enterprise beside the research preview one, and his panel selected containers by the image name `mcp-proxy`.

The proxy image has a different name in each generation. In the research preview, whose Helm chart is chart 2, the proxy image is `mcp-proxy`. In the current release, the proxy image is `tunnel-gateway`. A filter written for the old name therefore matches only the old install.

He adds `tunnel-gateway` to the filter and keeps `mcp-proxy` while both tunnels run, since the old install stays up until members have moved to the new connectors. One exception applies: a `3.0.0-alpha` release of the chart uses different values and image names, and upgrading from it starts with contacting the Anthropic account team.